**Adding a server that starts with `uv run main.py` to Claude Code**

*So I wrote a little document processing MCP server, and I normally launch it by typing `uv run main.py`. I'd like to call it "documents". What exactly do I type so Claude Code knows about it?*

Run this in your terminal:

```bash
claude mcp add documents uv run main.py
```

The line follows the general pattern `claude mcp add [server-name] [command-to-start-server]`. Here `documents` fills the server name slot, and `uv run main.py`, the same command you already use, fills the start command slot. That registers your Model Context Protocol (MCP) server with Claude Code, which then connects to it automatically at startup.